**Did you lower effort earlier? The first question when quality slips**

Weak output from a Claude model has two different fixes, and one question separates them. If an earlier change reduced the effort level, put it back. If not, try the next tier, for example Claude Opus 5.5 in place of Claude Sonnet 5.5, at that model's default effort. The opposite situation, acceptable quality at too high a cost, calls for staying on the current model and turning effort down. Effort is a per-request tradeoff lever on Claude Platform.